Three teams at a library consortium each need a plan for declined Claude requests. One runs a catalog terminal that makes plain HTTP calls. Another has an SDK app on a platform of its own choosing. The third picks a model according to each branch's budget.

Claude Platform has a different fit for each:

- **Server-side fallback** suits the terminal. One request yields an answer from a fallback model, and it works over HTTP or from a language with no SDK. It is a Messages API beta that needs the `fallbacks` field and `server-side-fallback-2026-07-01`.
- **Client-side fallback** suits the SDK app when the team wants the SDK to retry, or when server-side fallback doesn't cover its model or platform.
- **Retrying the refused request on another model** suits the third team, since the app's logic decides which model to use.

A request can't combine `fallbacks` with the client-side fallback middleware.